**How to set up a daily dependency audit as a Claude Code cloud scheduled task**

A dependency audit that runs each morning is one prompt on a recurring trigger, which is the kind of job that cloud scheduled tasks (formerly called routines) are meant for. A cloud scheduled task bundles a prompt, the repository it works on and any connectors it needs. Anthropic's infrastructure runs that bundle whenever the trigger fires. You write no script, run no server, maintain no workflow file and leave no machine on overnight.

**From the terminal.** Inside Claude Code, run the `/schedule` command and describe the job in plain language:

```
/schedule daily dependency audit at 9am
```

**From the web.** The same task can be built in a browser:

1. Open claude.ai/code/routines.
2. Give the task a name.
3. Write the instructions that describe what Claude should do in each session.
4. Pick a repository.
5. Choose a trigger.

**Choosing the trigger.** The audit uses a cron schedule, such as every morning at 9am. Despite the feature's name, a schedule is optional. A task can also start from an HTTP POST to its API endpoint, which lets your own code kick it off, or from a GitHub event such as a new pull request. A pull request triager would use the GitHub event, while a daily scan of Sentry tickets for the most urgent items would use a schedule.

**Limits to check first.** Hourly is the highest frequency for a recurring schedule, so a job that must recur more often needs a different tool. Cloud scheduled tasks are also a research preview, which means that their behavior and limits may change.